Before a week of election coverage, a newsroom editor wants to tell reporters which Claude models can look up today's news on the internet. The feature they need is web search in Claude, and it is available with these models:

- Fable 5.2, Fable 5.1 and Fable 5
- Opus 5.5, Opus 5, Opus 4.8, Opus 4.7 and Opus 4.6
- Sonnet 5.5, Sonnet 5 and Sonnet 4.6
- Haiku 5.5 and Haiku 4.5

A reporter using one of these thirteen models clicks the "+" button in the lower left corner of the chat window and selects "Web search." The new Claude experience has no such toggle. If the newsroom has a Team or Enterprise plan account, an Owner or Primary Owner must first enable web search for the workspace in Organization settings > Capabilities.